**Q: Checking my understanding: in Anthropic's Design plugin, does the design-system skill ask for accessibility details on brand-new components as well as on ones being documented?**

Yes, both the document template and the extend template specify a component's accessibility, and both use the same three items. They are the component's ARIA role, its keyboard interactions and how a screen reader announces it. The document template, used with `/design-system document [component]`, lays them out like this:

```markdown
### Accessibility
- **Role**: [ARIA role]
- **Keyboard**: [Tab, Enter, Escape behavior]
- **Screen reader**: [Announced as...]
```

The extend template, used with `/design-system extend [pattern]` for new components or patterns, differs in its keyboard line, which reads `[Expected interactions]`.